**A deal from start to finish in the deal-tracker skill**

The deal-tracker skill, in the investment-banking plugin of Anthropic's anthropics/financial-services repository, describes a deal's progress at three levels of detail: stages, key dates and milestones.

The broadest level is the stage. A deal begins at Pre-mandate, moves to Engaged, and passes through Marketing, IOI (indication of interest), Diligence, Final bids and Signing before it reaches Close, eight stages in all.

At setup the skill records six key dates for each deal: engagement date, distribution of the CIM (Confidential Information Memorandum), IOI deadline, management meetings, final bid deadline and target close.

The milestone table is the finest level, with 18 rows in this sequence:

1. Engagement letter signed
2. CIM / teaser drafted
3. Buyer list approved
4. Teaser distributed
5. NDA execution
6. CIM distributed
7. IOI deadline
8. IOIs received / reviewed
9. Shortlist selected
10. Management meetings
11. Data room opened
12. Final bid deadline
13. Bids received / reviewed
14. Exclusivity granted
15. Confirmatory diligence
16. Purchase agreement signed
17. Regulatory approval
18. Close

A teaser is an anonymous one-page company description, and an NDA is a non-disclosure agreement. In this sequence the teaser goes out before NDA execution and the CIM goes out after it.

Every milestone row has four fields beside its name: Target Date, Actual Date, Status and Notes. The status takes one of four values, which are On Track, At Risk, Delayed and Complete.